Before a company-wide rollout, an operations engineer needs to know whether her gateway deployment can cope with a morning rush of traffic. She doesn't want thousands of synthetic requests going on to the model provider, and she had started sketching a fake upstream server to absorb them.

The Claude apps gateway has a mode built for this. Claude Code 2.1.283 (September 25, 2026) added an opt-in `load_test_mode` block to the gateway's config so that a deployment can be load tested. With it, requests are built and signed but not sent upstream, and clients get a canned reply.

She adds the `load_test_mode` block to the config of the deployment under test and points her traffic generator at it. Replies in this mode are canned, so anyone connecting to that deployment gets no real model answer.